The `build-agent` skill in Anthropic's Small Business plugin (GitHub repository anthropics/knowledge-work-plugins) turns a task that a business owner keeps doing by hand into a named, reusable skill. One of its rules covers how Claude gathers the details of that task. If the owner has just walked through the task in the current conversation, Claude is told not to re-interview them about it. The skill gives its reason in five words: "The transcript is the spec." Claude is to extract the new skill's specification from what was already said and done.